Asking Claude Opus 5.6 a puzzle from Go and seeing its reasoning takes three pieces with the Anthropic Go SDK. First comes an adaptive thinking config (Claude picks how much to reason) with summarized display switched on. Next is the request struct, which references that config by pointer. Last, the Claude API call itself goes through `client.Messages.New`.

```go
client := anthropic.NewClient()
adaptive := anthropic.ThinkingConfigAdaptiveParam{Display: anthropic.ThinkingConfigAdaptiveDisplaySummarized}
params := anthropic.MessageNewParams{
    Model:     "claude-opus-5-6",
    MaxTokens: 16000,
    Thinking:  anthropic.ThinkingConfigParamUnion{OfAdaptive: &adaptive},
    Messages: []anthropic.MessageParam{
        anthropic.NewUserMessage(anthropic.NewTextBlock("Which is larger, 9.11 or 9.9?")),
    },
}
resp, err := client.Messages.New(context.Background(), params)
if err != nil {
    log.Fatal(err)
}
```